**Keeping a federation rule narrow for Idira Secure Workload Access**

In Workload Identity Federation on Claude Platform, a federation rule decides which incoming tokens can be exchanged for an Anthropic access token and which service account they act as. With Idira Secure Workload Access (SWA), the incoming token is a JWT-SVID, a short-lived JWT carrying the workload's SPIFFE ID. This rule admits one Kubernetes workload:

```json
{
  "name": "swa-prod-my-service-account",
  "issuer_id": "fdis_...",
  "match": {
    "subject_prefix": "spiffe://prod.example.com/k8s-nodegroup/ns/my-namespace/sa/my-service-account",
    "audience": "https://api.anthropic.com"
  },
  "target": {
    "type": "service_account",
    "service_account_id": "svac_..."
  },
  "workspace_id": "wrkspc_...",
  "oauth_scope": "workspace:developer",
  "token_lifetime_seconds": 600
}
```

The `subject_prefix` field holds the complete SPIFFE ID. A `*` belongs in this field only when part of the ID changes.

The `audience` field names the Claude API. Dropping it doesn't remove the check, since a rule without `audience` continues to look for `https://api.anthropic.com`.

The `target` points to an Anthropic service account, and the recommended pattern is one rule for each such account. When another workload needs different access, it gets a new rule and a new service account.

Finally, `token_lifetime_seconds` limits how long the issued access tokens last. It is a setting on the rule and applies to Anthropic access tokens. The lifetime of the JWT-SVID is configured separately, through the SWA trust domain's `jwt.token_ttl`.